**Before I connect Datarails FinanceOS to Claude, I want to confirm something: Claude can't change our budget figures through it, correct?**

Correct. The Datarails FinanceOS connector for Claude is read-only. Its listing on Claude's plugin marketplace states that it "never creates, modifies, or deletes financial data in Datarails." Through the connector, Claude can query and analyze your consolidated data, such as actuals, budgets and forecasts, but adding a record, editing a budget figure or removing data in Datarails is outside what the connector does. The names of its listed tools all begin with `get_`, `list_`, `profile_` or `start_`, and the `start_` tools are for aggregations and distinct values.